**Code review question: my teammate parses Claude's streamed tool arguments with a bare `json.loads`. The tool has `eager_input_streaming` on. Is that safe?**

It isn't. That field enables the Claude API's fine-grained tool streaming, in which the server neither buffers nor validates the tool's input, so the JSON you receive might be partial or invalid. A response whose stop reason is `max_tokens` can also end in the middle of a parameter. Accumulate all the fragments first, then guard the parse. In this Python sketch, `input_json` is the string built by concatenating the `partial_json` fragments:

```python
import json

try:
    tool_input = json.loads(input_json)
except json.JSONDecodeError:
    tool_input = None  # handle unparseable input
```

Give the failure branch real handling. One option is to return the unparseable input to Claude.